**Q: What does plain `/update` do in Anthropic's productivity plugin, with no flags?**

It does three jobs, according to the README for the productivity plugin in Anthropic's knowledge-work-plugins repository. It triages stale items, it checks memory for gaps, and it syncs from external tools if applicable.

The sync step is the conditional one. The plugin includes connections to project trackers such as Asana and Linear for task syncing, and the README notes that without connected tools, tasks and memory are managed manually. A separate variant, `/update --comprehensive`, is the one described as deep scanning email, calendar and chat to flag missed todos and suggest new memories.